Professional electricians use a reference assistant built on Claude Sonnet 5, and they grumble that it explains what a circuit breaker is before answering. The developer's fix so far is a list of bad sample replies labeled "never write like this."

Extra prompt instructions are the right tool for a specific kind of verbosity such as over-explaining, but the form matters. With Claude Sonnet 5, positive examples that show the appropriate level of concision tend to be more effective than negative examples or instructions about what not to do. The developer can replace the bad samples with a model exchange:

```text
Match the brevity of this example.
Question: The breaker trips when the dryer starts. What should I check first?
Answer: Check the dryer's startup draw against the breaker rating, then inspect the terminals.
```